Putting AI models and agents into production raises practical questions for an organization. It has to evaluate the newest Claude models, understand how safeguards work, think about cybersecurity in what Anthropic calls "the new era of LLM models," and run the rollout with visibility into how Claude is being used. Anthropic devotes one briefing to one question of this kind in its webinar series, "Claude in Production: Executive Briefings."